**Q: I assume I have to list the Claude Tag beta flag myself in `betas` before the Slack channel data source in Anthropic's Terraform provider will work. Correct?**

No, that value goes out without any configuration. The `anthropic_beta_claude_tag_slack_channel` data source, which reads a Slack channel set up for Claude Tag, always sends `experimental-claude-tag-2026-10-21` in the `anthropic-beta` header.

The `betas` argument is an optional list of strings for further values. Whatever you put there is sent in the same header in addition to two things: the always-sent `experimental-claude-tag-2026-10-21` value, and the `betas` set on the provider itself. Leaving the argument out of the data source still sends both of those.